The `plugin-authoring` skill is built into Claude Code, and version 2.1.290 improved it for users who make a mod. With the improved skill, Claude gives the one command that another person runs to install the mod the user made. Claude also writes that command in the install section of a README.